Two things are collected before a pull request is reviewed by Anthropic's code-review plugin: where the repository's relevant CLAUDE.md guideline files are, and what the change does. Finding the files falls to a haiku agent, which reports only their paths and covers the root file, when there is one, plus those in directories with modified files. The summary of changes comes next, from a sonnet agent that views the pull request. Both are preparatory steps of `/code-review` in anthropics/claude-plugins-official.